**Genome suggestions for human, mouse, rat and yeast**

The GEO/SRA workflow of the nextflow-development skill, in Anthropic's bio-research plugin, auto-suggests a reference genome based on a study's organism. It proposes GRCh38 for Homo sapiens, GRCm39 for Mus musculus, Rnor_6.0 for Rattus norvegicus and R64-1-1 for Saccharomyces cerevisiae (yeast S288C). These are among the common organisms the workflow covers; the full list of organism-to-genome mappings is kept in `scripts/config/genomes.yaml`.